**Allowed models** is the part of a seat tier in Claude for Government that determines which models a member sees in Claude Desktop. A seat tier is what the organization assigns to each member. Administrators can change a tier's **Allowed models**. Access changes straight away, while the member's model picker reflects the edit the next time they start Claude Desktop.